The knowledge graph guide in Anthropic's claude-cookbooks repository lives at `capabilities/knowledge_graph` and teaches how to build knowledge graphs from unstructured text with Claude. It covers four classical construction tasks: named entity recognition, relation extraction, entity resolution and entity summarization. The folder has three parts. `guide.ipynb` is the main tutorial notebook, `data/` holds gold-standard triples for evaluation, and `evaluation/` holds the precision/recall scoring scripts.